# Worked Example: From Competitor Research to Sixteen Ad Concepts With QuickDesign

This walkthrough chains four features of the QuickDesign CLI (`@quickdesign/cli`), using the Kizik commands from the project's quickstart. It assumes the CLI is installed and logged in.

**Look at existing ads.** Spy Brands queries a competitor ad library. It can return the ads of one brand, winners across brands, or trends for the current week. The first command searches for a brand by name with readable output, and the second takes a brand ID and asks for five active ads sorted by most impressions:

```bash
quickdesign spy brands --search "Kizik" --human
quickdesign spy brand-ads <brand-id> --status active --sort most_impressions --limit 5
```

**Profile the brand.** Brand DNA can scrape a site for its colors, fonts and logo. The full extraction, which Claude streams, goes further and draws out voice, audience and offer:

```bash
quickdesign brand dna https://kizik.com
```

**Produce concepts.** Smart Ad Creator starts from a product URL. It can make one concept ad, or in Advantage+ mode it runs 16 concepts in parallel:

```bash
quickdesign ad-creator advantage-plus \
  --product-url https://kizik.com/products/bowen-black --wait -o ./ads
ls ./ads/
```

The `./ads` folder then holds one .jpg for each concept that completed.

**Retrieve saved work.** The Designs commands reach a user's saved creatives directly through PostgREST and can list, fetch, download or archive them. The quickstart sets a Supabase key in the environment first:

```bash
export QUICKDESIGN_SUPABASE_ANON_KEY="<your supabase anon key>"
quickdesign design list --limit 10
quickdesign design download <id> -o ./out.jpg
```

The list is capped at ten designs, and the design named by `<id>` is saved as `./out.jpg`.